# Troubleshooting Claude Tag: no reply, missing chats and a closed Activity page

These entries cover Claude Tag, the Slack integration in which you tag @Claude to hand it work. It is available in beta on Team and Enterprise plans.

## Claude doesn't respond in one channel

Check whether the channel includes Slack guests. Such channels are governed by a separate setting called **Allow Claude to respond to guests**, which determines whether Claude responds there and with what access. It offers three choices: **Restrict**, **Channel only** and **Allow**. The setting starts on Restrict, and Restrict blocks Claude from guest channels entirely, so silence there is the expected default. Claude replies under either of the other two choices.

## A Slack conversation is missing from my Claude chat history

Nothing has been lost. A conversation that began in Slack doesn't appear in your Claude chat history at claude.ai/recents, so look for it in Slack. The separation runs in both directions: a conversation that you began in the Claude web app can't be reached from Slack. Each platform has its own conversation history.

## I can't open the Activity page

The page at **Organization settings > Claude Tag > Activity** opens for Owners only. If you aren't an Owner, ask one to look up what you need. The page shows every scheduled task and every one-time task across the organization, together with all network calls made using Agent Identity.